A component that runs on the user's own computer, an item named create-verification-skill and an item named e2e come together in one testing plugin in the Claude plugin marketplace. The locally running component is called E2e, and so is the plugin as a whole. Its listing at claude.com/marketplace/plugins/e2e describes E2e as a way to write, run and debug tests.